A developer who wants a Claude agent to consider each tool result before making its next move can request that in plain language. One suitable wording is: "After each tool result, reflect on what it shows and plan your next step before you act." With adaptive thinking enabled on `claude-opus-5-6` through the Messages API's `thinking` parameter, that sentence belongs in the system prompt, which the Python SDK accepts as the `system` argument of `client.messages.create`.